Claude Cowork can take a product problem statement and turn it into a structured PRD (product requirements document) with its open questions flagged. It works from a folder of the product manager's own files, such as the organization's PRD template, a recent PRD and research notes on the problem. Cowork reads those files, can interview the product manager about the problem when the prompt asks it to, and writes the new PRD back to the same folder.